An admin who types standing guidance for Claude in Slack must confirm it from the bar that shows up below the text, since the edit isn't saved while typing. The place to write it is Claude Tag admin settings: open the **Channels** tab, pick the **Slack** page, a workspace's page or a channel's page, and go to **General**. There the custom instructions field is named for its level, as **Slack instructions**, **Workspace instructions** or **Channel instructions**.